For a Python agent to receive readable status notes while its reasoning stays hidden, the Messages API request needs two particular arguments: adaptive thinking with the `"updates"` display, and the beta identifier. Both go to the beta version of the create method in the Anthropic Python SDK, next to the ordinary model, token, tool and message arguments. The notes that can then come back with text are Claude's progress updates.

```python
client = anthropic.Anthropic()

tools = [
    {
        "name": "read_file",
        "description": "Read a file in the repository.",
        "input_schema": {
            "type": "object",
            "properties": {"path": {"type": "string"}},
            "required": ["path"],
        },
    }
]

response = client.beta.messages.create(
    model="claude-fable-5-2",
    max_tokens=16000,
    tools=tools,
    messages=[{"role": "user", "content": "Why does the build skip the tests?"}],
    thinking={"type": "adaptive", "display": "updates"},
    betas=["thinking-display-updates-2026-08-18"],
)
```